**Is `cloudcli.googleapis.com` safe to allow?**

*I'm new to the self-hosted Agent Proxy. While filling in hosts for our Google Cloud entry, I nearly added `cloudcli.googleapis.com` and `geminicloudassist.googleapis.com`. A colleague said not to. Why?*

Your colleague is right. Both are examples of services that run commands as the caller. With a `gcp_access_token` entry in the proxy's secrets file (or an `aws_credentials` entry on AWS), the caller is the proxy's own cloud identity, and sessions acting as it could read its cloud secrets or get credentials that work outside the proxy.

Omit these two hosts, and other services that run commands as the caller, from the entry's `allowed_hosts`. Do so even if `SELF_HOSTED_AGENT_PROXY_BLOCK_DANGEROUS_CLOUD_CALLS`, the variable for best-effort blocking of risky cloud calls, is set.